# Pull request comments: a hand-written Python handler for Claude stream events

The function below receives each event of a streamed Claude Messages API response as a parsed Python dictionary. `state` collects the result.

```python
def handle(event, state):
    if event["type"] == "content_block_delta":
        delta = event["delta"]
        if delta["type"] == "text_delta":
            state["text"] += delta["text"]
        elif delta["type"] == "input_json_delta":
            state["tool_input"] = json.loads(delta["partial_json"])
    elif event["type"] == "message_delta":
        state["output_tokens"] += event["usage"]["output_tokens"]
```

**Comment 1, text branch: approved.** Text does arrive as `content_block_delta` events whose delta type is `text_delta`, as in `{"type": "content_block_delta", "index": 0, "delta": {"type": "text_delta", "text": "Hello frien"}}`. Appending `delta["text"]` is right.

**Comment 2, tool input branch: change required.** For a `tool_use` block, which carries Claude's request to run a tool, `partial_json` is only a piece of a JSON string. A value such as `{"location": "San Fra` makes `json.loads` raise an exception. Collect the pieces for that block's `index` and parse them after its `content_block_stop`.

**Comment 3, missing branch: change required.** A streamed `thinking` block finishes with a `signature_delta`, whether `display` is `"summarized"` or `"omitted"`. This handler drops it. Store the `signature` with its block.

**Comment 4, usage line: change required.** The counts in the `usage` field of `message_delta` are cumulative, and a stream can contain more than one such event. Replace `+=` with `=`.

**Suggested revision of the two faulty lines:**

```python
        elif delta["type"] == "input_json_delta":
            state["json_parts"].setdefault(event["index"], []).append(delta["partial_json"])
    elif event["type"] == "message_delta":
        state["output_tokens"] = event["usage"]["output_tokens"]
```